**While grepping our half-migrated repo I keep seeing `aws-external-anthropic`. What is it, and where should it appear?**

That string is the AWS identifier for Claude Platform on AWS, and it belongs in three spots:

- the base URL, `aws-external-anthropic.{region}.api.aws`, which serves Claude API paths of the form `/v1/{endpoint}`
- the service name used for SigV4 request signing
- the namespace that prefixes IAM actions

On Amazon Bedrock, the service name and namespace are `bedrock-mantle` for the `bedrock-mantle` integration and plain `bedrock` for `bedrock-runtime`. Any of those left in a signer or policy that now targets Claude Platform on AWS still needs converting.

Renaming the namespace isn't quite enough for IAM. Permissions for Claude Platform on AWS also include two STS actions.